**Relevant code files in the content-rich prompt example**

The content-rich debugging prompt example for Claude Code in Anthropic's guide "Scaling agentic coding across your organization" pastes in four items from its sample app: the login controller `controllers/userController.js`, the database configuration `config/database.js`, the current `.env` file and the schema of the `users` table. Inside the controller, a comment marks the failing line:

```js
// Generate JWT token - LINE 45 WHERE ERROR OCCURS
const token = jwt.sign(
  { userId: user.id, email: user.email },
  process.env.JWT_SECRET,
  { expiresIn: '24h' }
);
```